A school bursar inherited a fee-tracking workbook that has passed through six pairs of hands. It crawls whenever he asks Claude for M365 to add a column, and he cannot tell why, since the visible data looks modest.

Before giving Claude more work, he can find out what weighs the file down with two tools built into Excel. Review, Workbook Statistics shows counts of cells, formulas, and objects. Home, Find & Select, Selection Pane lists shapes and pictures, including hidden ones that do not show on the sheet. These checks matter because very large ranges, many shapes, or heavy formulas can make the Office app slow down or stop responding, and Claude for M365 waits on Office for every step it sends.